Claude's PR Steward can trigger your GitHub Actions workflows, both with its pushes and with the labels that it adds and removes. On a listed bot's pull request, those workflows can then run the updated dependency. A job that you skip for the bot with a condition on `github.actor` can run when PR Steward is what triggers the workflow. An example of such a condition:

```
github.actor != 'dependabot[bot]'
```

Check what any job guarded this way can reach.